Sessions created from a Claude Managed Agents deployment are uncapped unless a spend ceiling is configured. A configured ceiling is enforced, is stamped onto every session at the moment that session is created, and limits each session separately, so it is not a total across runs. Amounts are given in cents: a $5 ceiling is written "500". In the Anthropic Terraform provider, this setting is the optional `budget` argument of `anthropic_beta_deployment`.